A tester at a car-sharing cooperative needs checkpoints for a new login path, in which members use the Claude account they already have. She wants to know what should happen, and in what order.

The path is signing in with Claude, currently a beta feature, and it gives her four checkpoints:

1. The member chooses Claude, either from the cooperative's connector in Claude or from its login page, and signs in to Claude.
2. Claude's approval page displays the app's name and what it asks for: an account identifier and, if requested, the email address and name.
3. The member approves, and the browser returns to the cooperative's server.
4. The app receives a signed ID token with those details.

She notes in the test plan that behavior can change while the beta lasts.